`allowed_invite_domains` is an information-only control in Security posture, the page in claude.ai Organization settings that evaluates Claude settings against Anthropic's recommended controls. Information-only means that the control has no recommended value. Nothing therefore decides a passing or failing result for it: Security posture reports the control and does not rate it. The result it carries is `descriptive`, even when a person has attested to it.